One shared system prompt powers two features of a conference-management product. A speaker-briefing writer runs on Claude Fable 5.1, and a volunteer schedule assistant runs on Claude Sonnet 5.6. The prompt forbids most lists, bold text and other Markdown. Briefings now read as dense blocks, and volunteers get their setup steps as one long paragraph.

A strict anti-Markdown prompt can suppress structure that the content needs, and the adjustment depends on the model behind each Claude API call.

Claude Fable 5.1 already formats sparingly. For the briefing writer, remove the strict prompt or replace it with a shorter formatting rule.

Claude Sonnet 5.6 follows formatting instructions very closely. The schedule assistant should produce lists, so delete the rules against lists from its prompt.

For this product, that means splitting the shared prompt in two, so each feature carries the formatting guidance suited to its model.